**Q: A colleague told me the Zoom Video SDK for Linux depends on Qt5, and that the libraries already come inside the SDK download. Is that true, and what do I do with them?**

Your colleague is right on both counts. The Zoom plugin's architecture guide for the Video SDK on Linux, part of anthropics/knowledge-work-plugins, states that the SDK requires Qt5 libraries and that they are bundled in the SDK package. Setting them up takes two steps. First, copy the libraries from the `samples/qt_libs/Qt/lib/` directory inside the SDK. Second, create symlinks for the versioned libraries.